**Post-incident review: the inventory lookup that nobody answered**

*System:* an agent on Claude Managed Agents (beta, `managed-agents-2026-04-01`) running in a self-hosted sandbox. This is an illustrative incident, and the reasoning applies to any SDK language.

**What happened.** After a release, the agent called its inventory lookup, a custom tool, meaning a tool that a worker or a client has to serve. No result came back, and users reported that the conversation had frozen.

**First check.** The responder read the session's status and stop reason. The session was `idle` with the stop reason `requires_action`. For a custom tool call that never returns, this is the state to look for, because it narrows the search to two questions: is the call waiting for your tool confirmation, and does any worker or client serve that tool?

**First question.** A call that needs tool confirmation can leave the session in exactly this state, so it seems stuck when it is waiting on you. The responder established that the inventory call needed no confirmation and moved on.

**Second question.** The release had removed the lookup's handler from the team's client, and the matching worker change had not shipped. Neither side served the tool. In that situation the call never returns and the session remains `idle` with `requires_action`.

**Ruled out.** The same status and stop reason, with no error event, also appear shortly after a claim when a worker fails the work item because it cannot mount a memory store. This session had no memory store attached.

**Actions.** The team shipped the worker change, and the release steps now record which worker or client serves each custom tool.